Rollup mode is the date-range behavior of the Claude API's beta Get Skill Usage endpoint, `GET /v1/organizations/analytics/skills` (Claude Enterprise, `read:analytics` scope), enabled by `starting_date`. It sums addable counters across days, but it never sums a distinct count where that could double-count. A field's range value instead takes one of four forms: recomputed exactly over the window, approximate with typical error under 2%, null, or, for creation-event counts whose per-day values cannot overlap, a per-day sum that is itself exact. Each field's own description says which form applies.